**I manage operations across several departments. What does Anthropic say leaders and admins gain when teams build and share Claude plugins?**

According to Anthropic's README for the knowledge-work-plugins repository, Claude becomes a cross-functional expert as a team builds and shares plugins, which are bundles of skills, connectors, slash commands and sub-agents for a job function. The context that the team defines, such as its terminology, org structure and processes, gets baked into every relevant interaction. Anthropic's stated result is that leaders and admins "can spend less time enforcing processes and more time improving them."